Printing a quote together with its source is how a C# app can credit the search results behind a Claude API answer. When the cited material is a `search_result` block, the two values to read are `CitedText` and `Source`. The C# SDK type offering them is `CitationsSearchResultLocation`; note the `s` at the end of `Citations` when typing the case label.

```csharp
foreach (var citation in text.Citations ?? [])
{
    switch (citation.Value)
    {
        case CitationsSearchResultLocation s:
            Console.WriteLine($"From {s.Source}: {s.CitedText}");
            break;
    }
}
```